Migration to Claude Opus 5.6 for Messages API code is organized by starting model, each with its own changes and its own checklist. Three cases fall outside the direct list. An Opus model older than Claude Opus 4.1 follows the Claude Opus 4.1 path. A Sonnet model older than Claude Sonnet 5 goes through the Claude Sonnet migration guide first. Claude Managed Agents use separate steps for moving an agent to a new model.